The fallback credit token, used for your own retry after a refusal, is affected by schema-mismatched output under server-side fallback, a Claude API beta. The rules apply when the requested or a fallback model is later than Claude 5.5. If the mismatched output was a tool call, the refusal carries no token. If it was JSON output, redeeming the token can return a 400 error. Resend without the token if no server tool ran. If one ran, return the error to your caller, because a retry runs and bills the tool again.